An essay-feedback service for students counts tokens before each submission to show a length warning. It runs on Amazon Bedrock through the `bedrock-mantle` endpoint, and the developer wants Claude Sonnet 5.6 but isn't sure which name or endpoint to use.

On Amazon Bedrock, the Claude Sonnet 5.6 model ID is `global.anthropic.claude-sonnet-5-6`. That ID is for the `bedrock-runtime` endpoint, which offers the `InvokeModel` and `Converse` APIs.

The developer first checks the list of models that `bedrock-mantle` supports. If Claude Sonnet 5.6 isn't on it, the service should call `bedrock-runtime` instead. Before changing endpoints, the developer checks support for each feature that the service uses. Token counting is one such feature, and the length warning depends on it, so that check belongs ahead of the move to `bedrock-runtime`.